Before sharing a repository with classmates, a student notices that her Go flashcard maker has her Claude key typed straight into `main.go`. For local development with the Claude API Go SDK, a key should not be hardcoded, and the preferred client takes no arguments:

```go
client := anthropic.NewClient()
```

This form resolves credentials from the environment: `ANTHROPIC_API_KEY`, or `ANTHROPIC_AUTH_TOKEN`, or an `ant auth login` profile. She removes the literal, sets the variable on her machine, and each classmate supplies a credential in the same way.

The SDK also has an explicit form, which uses the `github.com/anthropics/anthropic-sdk-go/v2/option` package:

```go
client := anthropic.NewClient(
    option.WithAPIKey("your-api-key"),
)
```

`option.WithAPIKey` is reserved for cases in which a program must inject one specific key. A flashcard project running on a laptop has no such requirement, so the first version is the one she commits.